# How skills appear in the Compliance API activity feed

The Compliance API lists what happened in an organization through `GET /v1/compliance/activities`, and each entry has an activity type. Several types describe the life of a skill in Claude.

**Versions.** The served version of a skill is the one members get. `claude_skill_served_version_updated` marks a change to it, which happens when an administrator or the owner picks a version, when a saved version becomes the served one, or when an accepted library submission is published into the skill. A version that is served the moment it is saved may show up only as `claude_skill_version_created`.

**Scans.** When a security scan of a skill finishes with a verdict, the feed gains `claude_skill_security_scan_completed`. An administrator can allow a version despite the verdict. Both that allowance and its revocation are logged as `claude_skill_security_scan_override_updated`.

**On and off.** A user's own toggles produce `claude_skill_enabled` and `claude_skill_disabled`. Automatic changes have separate types. `claude_skill_auto_enabled` carries a `trigger` field with the cause, for instance another member sharing an eligible skill. `claude_skill_auto_disabled` applies when a skill that was turned on automatically is turned off automatically, and its `reason` field says why.

**Skills that work as plugins.** These are recorded under plugin types instead:

| Skill type | Recorded instead |
|---|---|
| `claude_skill_created` | `claude_plugin_created` |
| `claude_skill_deleted` | `claude_plugin_deleted` |
| `claude_skill_enabled` | `claude_plugin_enabled` |
| `claude_skill_disabled` | `claude_plugin_disabled` |
| `claude_skill_version_created` | `claude_plugin_version_created` |
| `claude_skill_replaced` | `claude_plugin_version_created` |
| `claude_skill_served_version_updated` | `claude_plugin_served_version_updated` |
| `claude_skill_security_scan_completed` | `claude_plugin_security_scan_completed` |
| `claude_skill_security_scan_override_updated` | `claude_plugin_security_scan_override_updated` |

The replacement row is the irregular one: replacing such a skill yields `claude_plugin_version_created`.